**Is there a worked example that gets a complete session request out of the Anthropic Terraform provider, so I don't have to stitch the IDs together by hand?**

Yes. See the `managed-agents/coding-agent` example in the `anthropics/terraform-provider-anthropic` GitHub repository, at `examples/managed-agents/coding-agent`. It renders the whole request body for a session as one Terraform output named `session_request`. Print that output with:

```bash
terraform output -raw session_request
```

The printed body can be passed to the SDK's method for creating a session. The output comes from that example's configuration, so the command works where `session_request` is defined. The SDK call is what starts the session, because the provider doesn't treat sessions as resources.